"Service Quality Monitoring" is a guide in the Zoom plugin for Claude, stored under `partner-built/zoom-plugin` in the `anthropics/knowledge-work-plugins` repository. It covers monitoring video, audio and screen sharing quality during meetings, with C++ examples such as the `QualityMonitor` class. The guide states in its "Last Updated" line that it is based on Zoom Windows Meeting SDK v6.7.2.26830.